**The `citation` key inside a streamed delta**

`delta.citation` holds the citation object in a `citations_delta` event streamed by the Claude Messages API. The key is singular, even though the delta type and the `citations` list on a text block are both plural. Inside it are the citation's fields, including `type`, `cited_text` (the quoted source passage) and `document_index` (which document was cited). One level up, beside `delta`, the event's `index` names the content block that should receive the citation.

```sse
data: {"type": "content_block_delta", "index": 0,
       "delta": {"type": "citations_delta",
                 "citation": {
                     "type": "char_location",
                     "cited_text": "...",
                     "document_index": 0,
                     ...
                 }}}
```